**Is a stronger model hiding behind a gate?**

At a small architecture-software firm, a developer hears that Anthropic offers a model only some organizations can use. She wonders whether her design-review agent is missing extra power, and she considers delaying launch to chase access.

The model is Claude Mythos 5.2, with model ID `claude-mythos-5-2`. It is available only to organizations verified through Anthropic's verification programs, such as the Cyber Verification Program. Its capabilities are the same as those of Claude Fable 5.2.

That equivalence settles her question. Claude Fable 5.2 (`claude-fable-5-2`) is Anthropic's most capable model open to all customers, so her unverified firm can get the same capabilities through it. An organization that has been verified through one of the programs can use `claude-mythos-5-2`. Hers builds on Claude Fable 5.2 and keeps its launch date.